**I keep seeing a Claude plugin called Gabbiere, with some Italian under the name. What is it supposed to do, and who makes it?**

Gabbiere is a plugin in the Claude marketplace, made by GLP Labs. Its listing describes what it shows with an English tagline: "What the AI is doing, in plain words, under every action". The Italian you noticed is the same tagline in a second language: "Cosa fa l'AI, in parole semplici, sotto ogni azione". Both versions appear together on the listing, English first. According to that description, the plugin puts a plain-language account of the AI's activity beneath each action.